A treasury analyst has asked for an export of how her company's crypto transactions map to accounts, and she wonders how the finished file reaches her machine. The tres-erp-rule-suggestions skill in the TRES Finance plugin handles this presync report by polling. After triggering the export, Claude runs a GraphQL `report` query every 5 seconds, for at most 60 attempts:

```graphql
query {
  report(name_Icontains: "<exportName>", limit: 1, ordering: "-createdAt") {
    results { id status progress link }
  }
}
```

The `name_Icontains` argument holds the export name, `limit: 1` with `ordering: "-createdAt"` selects a single report, and each result returns its `id`, `status`, `progress` and `link`. When `status` reads `DONE`, Claude uses `curl` to download the `link` URL to `data/<org_name>/presync.xlsx`, alongside the other data files it wrote for the organization in the working directory.